MCP server integration in Claude Managed Agents (beta, header `anthropic-beta: managed-agents-2026-04-01`) is split across two requests. First, `POST /v1/agents` creates an agent that declares the server:

```json
{
  "name": "MCP Agent",
  "model": "claude-opus-5-6",
  "mcp_servers": [
    { "type": "url", "name": "my-tools", "url": "https://my-mcp-server.example.com/sse" }
  ],
  "tools": [
    { "type": "mcp_toolset", "mcp_server_name": "my-tools" }
  ]
}
```

Second, `POST /v1/sessions` creates a session that attaches a vault, the resource that contains credentials for that MCP server URL:

```json
{
  "agent": "agent_abc123",
  "environment_id": "env_abc123",
  "async_tools": { "type": "enabled" },
  "vault_ids": ["vlt_abc123"]
}
```